**Design note: a token-refresh service for Linked billing**

*Context.* Our app uses Linked billing through Claude Platform OAuth. It is a Beta Service, so it is prerelease, may be unsuitable for production use, and may change its endpoints, parameters or behavior during the beta. Agents run in sandboxes whose code we don't fully control, each serving one customer. We use per-customer OAuth access tokens so that a faulty or leaking sandbox can charge only the customer it works for.

*Storage.* For every customer we keep four values: the access token, the refresh token, and the expiry time of each. They live in a secret store that only the refreshing service can read, because possession of an access token is enough to bill that customer until the token expires.

*The constraint that shapes the service.* A refresh token is good for one use. One repeat inside 30 seconds is tolerated for recovering a lost response. If a used token reaches the token endpoint later than 30 seconds after its first use, the customer's connection ends and we must link them again.

*Decisions that follow.*

- A single service performs all refreshes, with at most one in flight per customer.
- Replicas of that service share a lock. A replica takes it before reading the customer's stored tokens and releases it only after the new tokens are written.
- The new refresh token is persisted before anything uses the new access token.
- Automatic retries for the refresh request are disabled in the HTTP client and in every proxy.

*Incidents.* For a leaked token, we unlink the customer first and link them again afterward. For a lost refresh token, linking again is the fix. After a failed refresh we do not resend blindly, since certain retries end the connection and certain failures call for pausing every customer's refreshes.